Amara has been following the Model Context Protocol (MCP) project in chat for a month and keeps seeing references to calls that have already happened. She has started asking people one by one when the next call is and copying the answers into her own planner.

She can stop collecting times by hand. The MCP meeting calendar at meet.modelcontextprotocol.io lists the project's open group meetings and maintainer meetings, so opening that address shows her what is scheduled.

For the calls she missed, the calendar is not the place to look. Meeting agendas and notes are kept in GitHub Discussions in the modelcontextprotocol/modelcontextprotocol repository, under the Meeting Notes categories. Amara can use the calendar to find a meeting and those Discussions to read its agenda or notes.